# Decision guide: changing the road trip planner quickstart's behavior

The road trip planner in anthropics/claude-quickstarts runs on Claude Managed Agents. Which mechanism to use depends on what should change.

**A different model for one trip.** Use the `agent_with_overrides` selector when creating the session:

```ts
client.beta.sessions.create({
  agent: { type: "agent_with_overrides", id: agentId, model: "claude-opus-5" },
  // ...
});
```

Only that session is affected, and no copy or new version of the stored agent results. `system`, `tools`, `mcp_servers` and `skills` accept overrides in the same way.

**A different place for a secret.** A vault credential's `injection_location` controls whether its placeholder is replaced in the header or the body. One `ant` CLI call updates it on the live credential, without rotating the secret or redeploying:

```bash
ant beta:vaults:credentials update \
  --vault-id "$vault" \
  --credential-id "$nps" \
  --auth '{type: environment_variable, injection_location: {header: false, body: true}}'
```

Read `$vault` from `claude-lock.json`. Get `$nps` from `ant beta:vaults:credentials list --vault-id "$vault" --format jsonl`, filtered on `.auth.secret_name`. These particular values break National Park Service calls on purpose.

**Different rules for when drafts are reviewed.** Look to the planner's system prompt in `agents/roadtrip-planner.md`. The multiagent roster only grants the ability to consult the Plan reviewer, and the prompt decides when: new day-by-day itineraries are reviewed, quick factual answers are not. No tool call or app request triggers the send, which shows up only as thread events. After editing the file, re-run `./agents/setup.sh` to publish a new version for new trips.

**An audience beyond the local machine.** The demo has no user accounts, just a cookie linking one browser to one session, and its README says to run it on localhost. A fork should keep the three built-in protections and put real authentication in front of all four routes before exposure.